**Q: How do I get self-hosted Claude Managed Agents? I can't find a way to turn it on.**

Access to self-hosted Claude Managed Agents is something you request, and the request goes to your Anthropic account team. Contact them and ask for it.

Before you do, check whether you belong to a Claude Console organization that already has access. If you do, sign in to the Claude Console at https://platform.claude.com and switch to that organization. After switching, reload the self-hosted documentation page that you were trying to read. The account team is the route for the case where none of your organizations has access yet.